# Before and After: Rewriting the Tool Loop of a Claude API Property-Search Agent

The agent often requests three independent, read-only tools in one response: listings, transit times and school locations. This is parallel tool use. The original loop, in pseudocode, wasted it:

```text
wait for the full response
for each tool call:
    run it and wait
    send its result in a separate user message
```

The rewrite streams the response:

```text
on content_block_stop for a tool call:
    validate parsed input against the tool's schema
    if valid, read-only and independent: start it now
when the response ends:
    if stop reason is not tool_use: discard early results
    else: start remaining independent tools concurrently
          run ordered or side-effecting tools in sequence
          send all results in one user message, before any text
```

**Concurrency.** Parallel calls remove latency only when the application runs them at the same time and returns the results together, ahead of any text. We also confirmed that nothing in the code disables parallel calls. The tool that books a viewing has side effects, so it stays sequential.

**Early start.** Every tool call in a stream ends with its own `content_block_stop` event, so the listings search can begin while Claude is still writing the transit call. Schema validation comes first, and the result is kept only when the stop reason is `tool_use`.

**Why booking is excluded.** Standard practice is to inspect the stop reason before running a tool. Starting early is an intentional exception, because that value is still unknown, and so it is restricted to read-only tools.

**The slowest tool.** Transit lookups remained slow. We now cache repeated routes, apply a timeout, and keep the lookup off the critical path when the user has not asked about commuting.